**My interceptor tests throw `IllegalStateException`. Is production broken too?**

We upgraded the Claude Java SDK from v2 to the release for API version `2026-10-21`. Tests that used to pass now fail at this `build()` call, and I'm nervous about deploying:

```java
HttpRequest request = HttpRequest.builder()
    .method(HttpMethod.GET)
    .build();
```

**Answer:** The builder now requires a base URL, and `build()` throws an `IllegalStateException` when none is set. In v2 the same code returned a request whose `baseUrl()` was `null`. Only requests that you construct yourself are affected, such as these test fixtures. Requests built by the SDK already carried a base URL, so this change doesn't touch them. Add a call such as `.baseUrl("https://api.anthropic.com")` before `.build()` wherever your own code builds an `HttpRequest`.